`max_tokens=` on `client.messages.create()` is the Messages counterpart of `max_tokens_to_sample=`, the name used by `client.completions.create()`. When Text Completions code is ported for the `anthropic` Python SDK 1.x, which removes `client.completions.create()`, the keyword is renamed. Its neighbor `stop_sequences=` needs no such treatment and carries over unchanged.

```python
message = client.messages.create(
    model="claude-opus-5-6",
    max_tokens=256,            # was max_tokens_to_sample=256
    stop_sequences=stops,      # same as in the completions call
    messages=[{"role": "user", "content": "Why is the sky blue?"}],
)
```